An organization that is not on Claude Enterprise cannot manage Claude's Slack channel and workspace settings through an API call to Claude Tag, the feature in which Claude answers mentions in Slack threads. That programmatic control is restricted to Claude Enterprise organizations, and it is currently released as a beta. The interface with these two conditions is the Claude Tag API.